**Q: We want to know how often AI answers name our brand or cite us. Can the AI Search & SERP plugin count that, and how would I know what the number is out of?**

The ai-brand-citation-visibility skill in Automations.app's AI Search & SERP plugin is built for this. As its Claude marketplace listing describes it, the skill measures distinct brand mentions and citations within a declared set of AI-answer observations, so the count is tied to a stated set of answers. The measurement comes with transparent denominators (the totals a count is measured against), aliases (other names for the brand), deduplication and missing data. SERP, in the plugin's name, is short for search engine results page.